Take three runs of the Compliance API's daily Security posture check: the attestation is absent, then the organization is not read, then the attestation is absent again. The middle run is neutral, as a `not_evaluated` run would be, so the two counted runs resolve the row 10 placeholder that stood in for the attestation's missing activity. Flag that resolution for review, except where both runs show `descriptive` or where a newer stored activity or an unresolved row 10 mismatch for the control accounts for it.